Priya maintains an internal scheduling tool that touches Zoom meetings and phone calls, and something between the two has broken. Before she spends an afternoon in logs, she wants a short checklist that rules out basic setup mistakes.

The Zoom plugin for Claude, kept in the partner-built folder of Anthropic's knowledge-work-plugins GitHub repository, has one: the "General Skill 5-Minute Preflight Runbook" at `skills/general/RUNBOOK.md`. It is meant to be used before deep debugging and before troubleshooting integrations that span several Zoom products. It walks through integration surface, credentials, lifecycle order, event handling, cleanup, quick probes and a decision tree.

Priya should not mistake it for the skill itself. The skill's entrypoint is `SKILL.md`, and the runbook describes itself as an operational convention that is recommended, not a required skill file.